**Q: I changed the advisor model on my agent, but the session I already had open seems to be using the old one. Did my change fail?**

That behavior is expected. In Claude Managed Agents (beta header `managed-agents-2026-04-01`), the advisor is the stronger model declared as `{"type": "advisor", "model": ...}` in the agent's `multiagent` roster, and it is fixed for a session when that session is created. Changing it on the agent affects sessions created afterward and leaves a running session as it was. To use the new advisor, create a new session from the changed agent. You can check which model handled a consultation by retrieving the advisor thread with `client.beta.sessions.threads.retrieve` in Python and reading `thread.agent.model`. On a platform advisor thread, `thread.agent.type` is `"advisor"`.